**Is a Claude API key still needed once agents run on a cloud provider?**

No. A self-hosted Claude Managed Agents server that calls Amazon Bedrock, Claude Models on Google Cloud (Google managed), Microsoft Foundry, or your gateway through a non-default `inference.provider` authenticates with that provider's credential. Only the value `anthropic` calls for a Claude API key. Under the other values, whatever sits in `ANTHROPIC_API_KEY`, `ANTHROPIC_AUTH_TOKEN`, or `ANTHROPIC_BASE_URL` is disregarded, unless you have told the server to take a model gateway's key from one of them.